**Questions and answers: fetching a single organization record with the Anthropic Go SDK**

These answers cover `Get` methods on the beta services under `client.Beta.Organization` in anthropic-sdk-go.

*How do I read the data controls of a Google project?* Call `client.Beta.Organization.Providers.Google.Projects.DataControls.Get` with the context, the project number and an `anthropic.BetaOrganizationProviderGoogleProjectDataControlGetParams` query. It sends GET /v1/organizations/providers/google/projects/{project_number}/data_controls.

*What identifies the Google project?* The project number does, passed as the string argument `projectNumber`.

*How are those controls changed?* `DataControls.Update` takes the project number and `anthropic.BetaOrganizationProviderGoogleProjectDataControlUpdateParams`, and sends POST to the same path. Reading and updating both return `*anthropic.BetaGoogleManagedProjectDataControls`.

*Does every `Get` need a params struct?* No, `Invites.Get` takes only the context and the invite ID, and calls GET /v1/organizations/invites/{invite_id}. `ServiceAccounts.Get` adds an `anthropic.BetaOrganizationServiceAccountGetParams` query after the service account ID, and `ExternalStorage.Get` likewise takes a params struct after the external storage ID.

```go
org := client.Beta.Organization
invite, err := org.Invites.Get(ctx, inviteID)
account, err := org.ServiceAccounts.Get(ctx, serviceAccountID, accountQuery)
storage, err := org.ExternalStorage.Get(ctx, externalStorageID, storageQuery)
controls, err := org.Providers.Google.Projects.DataControls.Get(ctx, projectNumber, controlQuery)
```

*Does fetching an invite return the same type as creating one?* Yes, it does. `Invites.New`, which sends an `anthropic.BetaOrganizationInviteNewParams` body with POST /v1/organizations/invites, and `Invites.Get` both return `(*anthropic.BetaOrganizationInvite, error)`.

*What does `ExternalStorage.Get` return?* It returns `*anthropic.BetaExternalStorage` from GET /v1/organizations/external_storage/{external_storage_id}.